An agent being used to test tools can be asked for more than an answer. In the Claude Cookbook tool evaluation notebook from September 10, 2025, the agent, running on `claude-sonnet-4-6`, is told to use the tools it was given and to write an account of its steps inside `<summary>` tags, comments on the tools inside `<feedback>` tags, and its final answer inside `<response>` tags, which must come last. These instructions live in a Python string passed as the `system` argument of `client.messages.create` in the `anthropic` SDK:

```python
system=EVALUATION_PROMPT,
```

That string is named `EVALUATION_PROMPT`.